A pull request arrives for a museum's audio-guide scripting agent. It adds `-e ANTHROPIC_ENVIRONMENT_KEY` to the container launch, and the description reads: "The worker dies at startup complaining about this key, and nothing runs."

The reviewer should reject it. In a per-session self-hosted sandbox for Claude Managed Agents (beta), that error has two possible causes. Either the worker has no usable work item secret (the credential Anthropic issues for one session) and no key, or the worker is too old to run on the secret alone. Adding the environment key would put access to every session in the environment where the agent's commands can read it.

Two checks replace the patch. Confirm that the worker is at least `ant` CLI 1.32.0, Python SDK 1.5.0, TypeScript SDK 0.125.0, or Go SDK 1.72.0. Then confirm that the secret actually reaches the sandbox, for example as `ANTHROPIC_WORK_SECRET`.